**Adding a federation issuer or seeing the existing ones**

A new federation issuer is added to an organization by sending a `POST` request to `/v1/organizations/federation_issuers` in the Claude API; this operation is named Create Federation Issuer. Seeing the issuers takes a `GET` request to that same path, the operation called List Federation Issuers. In each case the caller authenticates with an `org:admin`-scoped OAuth access token rather than an Admin API key, which the two endpoints do not accept.

```
GET /v1/organizations/federation_issuers
```